**Q: I assumed a multiplayer agent was just a normal chatbot that several coworkers happen to use. Is there more to it?**

There is. In the Claude Academy course Building Effective Human-Agent Teams, the difference between multiplayer agents and single-player AI lies in capabilities. A multiplayer agent has an identity of its own and a memory of its own. It also has context that it can share across the team or with other agents. Single-player AI, by comparison, works as an extension of one individual. The three multiplayer capabilities matter because they are what let humans and agents work together toward a shared goal.